**Continuing a paused batch turn with its earlier output**

Claude needs its earlier output to carry on after a pause in a Message Batch. Gather the `content` blocks from all responses of the turn so far, and place them in a single `assistant` message at the end of the request. Add no such message while no block has completed. Submit the request, without streaming (batches lack it), in a new batch along with the token from `stop_details.resumption`:

```json
"resumption": { "type": "enabled", "token": "Er0BCkYIBxgC..." }
```

The turn can pause again, so repeat the check and resend until it ends. This loop is how Resumable Messages (beta, `resumption-2026-10-08`) works in batches.